Telegram refuses any message longer than 4096 characters, so the Telegram plugin for Claude Code breaks long replies into pieces. Where a break falls depends on the chosen strategy: `newline` favors paragraph boundaries, whereas `length` makes the cut right at the limit. That strategy is stored in the `chunkMode` key, and the threshold at which splitting happens is stored in `textChunkLimit`.